**A call that never reaches `tool.check`**

No ask is raised, `tool.check` does not run and the host receives no question once a person's classic `PreToolUse` hook has allowed a call in Claude Code. Loading plugins makes no difference here, as the outcome matches a session that has none. This path lies beyond the reach of sec-default, the built-in mod that holds deny and ask verdicts over a person's plugins on `tool.check`.